Claude Frontier Academy is a training program run by Anthropic. Organizations nominate their strongest people to take part, and those people build deep, hands-on skills with Claude, Anthropic's AI model. Entry is by nomination only. The first program under the Academy is the Frontier Deployed Engineer Residency, which is aimed at hands-on software engineers.